Before launch, the developer of a wedding seating and vendor planner set strict tool permissions on the agent and expected them to hold back any large background job until someone approved it. A job started anyway after a planner asked for 200 venue brochures to be compared.

That matches how dynamic workflows behave in Claude Managed Agents (beta, header `managed-agents-2026-04-01`, `multiagent_20261001` type, not on Amazon Bedrock). A workflow run, the background execution of a program that runs many agents, has no API call of its own. The developer describes the work in a `user.message`, and the agent determines whether and when to start a run. Permission policies cover the tools that the run's agents call; they don't cover starting the run. To influence the decision, describe when a run is appropriate, either in the `user.message` or in the agent's system prompt.